Gwen directs platform engineering at a publisher. The ownership file says one group handles the build system, but old threads show someone else answering, and one veteran seems to have fixed nearly everything.

In Anthropic's oncall-kit repository, the `oncall-setup` skill brings both issues to the escalation owners block of Phase 2 (Interview). Phase 1 flags each place where CODEOWNERS or module ownership disagrees with who actually responded. In the Interview, Claude resolves every such routing-tree conflict by asking the team, and it collects the real group handles, routing to groups rather than individuals.

If Phase 1 also flagged a bus-factor finding, meaning one person handled most incidents across classes, Claude raises it as a resilience question. The team decides whether the routing tree should distribute load differently than history did.